Reaching Claude Fable 5 or another Covered Model from a first-party (1P) Claude API organization doesn't require giving up zero data retention (ZDR) everywhere. These models need 30-day retention, so one dedicated workspace can be switched to standard retention while the rest stay on ZDR; the setting is at Workspace > Manage > Privacy Controls. Full removal of ZDR goes through the Anthropic account team. Both routes fall outside Anthropic's Business Associate Agreement (BAA) and must not carry protected health information (PHI).